Chloe is finishing a chemistry thesis with help from Claude Pro. Early in the month she prepaid for $50 of extra use at a discount, and it ran out quickly. She assumes the offer is once a month and that she must wait before getting the lower price again.

There is no need to wait. Claude usage bundles, which are discounted pre-purchases of usage credits, can be bought several times in the same month. She can purchase as many as she likes up to the monthly limit, which is $2000 in value for Pro, Max and Ultra plans and $3000 in value for Team plans.

With $50 in value bought so far, Chloe is far below her limit. She can return to Settings > Usage, click "Buy usage," and choose another $50 bundle for $45 or a $250 bundle for $200.